A two-person engineering team at a furniture retailer wants an assistant for its back-office staff but does not want to run the agent loop or keep conversations alive on its own servers. The anthropics/commerce-agents repository has a version of its merchant agent for this case. The merchant agent is the one a business's staff use to run the back office, and the `merchant-agent/managed-agents` directory runs it as an Anthropic-hosted agent on the Managed Agents API, which is in beta.

The work is divided between two parties. The platform runs the loop and holds the session. The repository supplies the skills, the prompt and the tool contracts, which are defined once for the merchant agent and also run on the Messages API and the Claude Agent SDK. The team's portal sends `user.message` events to the hosted agent and handles the events that come back.